**`client.beta.environments.create` with `anthropic_cloud`**

`client.beta.environments.create` is the Python SDK method that creates an environment for Claude Managed Agents (beta). It takes a `name` and a `config`. With `"type": "anthropic_cloud"` in the config, the result is a cloud environment, and the nested `"networking": {"type": "unrestricted"}` setting gives it unrestricted network access. The returned object's `id` is later supplied as `environment_id` when a session is created.

```python
env = client.beta.environments.create(
    name="proposal-meridian",
    config={"type": "anthropic_cloud", "networking": {"type": "unrestricted"}},
)
```